A research team's Claude Tag sessions need to consult a wide, shifting range of websites. Their administrator, Graham, has been extending a host list by hand every week and it never catches up.

An allow rule can cover every host at once. Using Update Bundle Domain, the beta Claude API endpoint that edits a Bundle Domain (a network rule of a Bundle), Graham sets `match.hosts` to a list containing only an asterisk:

```json
{"match": {"hosts": ["*"]}}
```

Two restrictions apply to `*`. It cannot appear together with other hosts, so `["*", "example.com"]` is not permitted and his old entries have to go. It also cannot be used in a block rule, which means Graham can't refuse all hosts this way. The rule's existing `methods`, `path_patterns` and `ports` stay unchanged by this request and still define which requests are covered.